# Troubleshooting stalls and failures in Claude Code 2.1.336

The entries below cover four symptoms whose handling changed in Claude Code 2.1.336 (December 3, 2026). Run `claude --version` to check the installed version.

**WebFetch abandons a slow site.** The release made WebFetch, Claude Code's tool for retrieving web content, stop after 30 seconds in which a site sent no data. The earlier wait was a minute or more. A site that stays silent longer than that calls for a different limit, which `CLAUDE_CODE_WEBFETCH_SILENCE_MS` sets. This command starts Claude Code with the limit turned off:

```bash
CLAUDE_CODE_WEBFETCH_SILENCE_MS=0 claude
```

**Claude Code fails to start in VS Code.** Read the extension's error banner first. In 2.1.336 the error began naming the fix when a program or wrapper is missing, Try again appeared after more kinds of failure, and the keyboard returned to the message box.

**A plugin marketplace or plugin fails in VS Code.** Open Manage plugins. After the update, a failed attempt to add a marketplace showed the source, and load errors said where to look. In the extension's new look, the newer of its two interface designs, installed plugins also said when a server failed.

**Claude Code on the web shows "Some messages may be missing".** This notice appears in cloud and Remote Control sessions. The release changed the page so that it usually kept trying to load the messages without a click, which makes a short wait a reasonable first step.